Engineers paste release notes into an upgrade-planning chatbot one message at a time. The bot labels each quote with its file, but its lookup table is rebuilt from the newest message only, so later quotes get an earlier file's position or an out-of-range error.

With citations in the Claude Messages API, each citation has a `document_index`. It is a 0-based position in the list of all document content blocks in the request, and that list spans every message. If the first user message holds two documents and the third holds one, the last document is index 2. In Python, with `messages` as sent to `claude-opus-5-6` and `citation` as a JSON citation object:

```python
documents = [
    block
    for message in messages
    if isinstance(message["content"], list)
    for block in message["content"]
    if block["type"] == "document"
]
cited_document = documents[citation["document_index"]]
```

Build the list from the same request that produced the response.